A recruiting tool starts its agent as soon as a recruiter opens the page, planning to hand over the calendar login later, once the recruiter connects an account. The follow-up request carrying those credentials fails every time.

In Claude Managed Agents, a session refers to MCP credentials through vault IDs, held in `vault_ids`. That field is create-only: it can be set when the session is created, and any update request that sets `vault_ids` is rejected.

So the tool should reverse its order. It collects the account connection first, then creates the session with the needed `vault_ids`. If different credentials are needed afterwards, they go into a new session's creation request. An update can still override `title`, `metadata` and the session-local `agent.tools` and `agent.mcp_servers`, and it can change or remove a `budget`, but not set vault IDs.